What is a workload asking of a model? It might need careful reasoning, working code, output in more than one language, attention across a very long input, honest answers, or an understanding of pictures. Those six demands match the six strengths Anthropic lists: reasoning, coding, multilingual tasks, long-context handling, honesty and image processing. The models credited with them are the current Claude lineup of Claude Haiku 5.5, Claude Sonnet 5.6, Claude Opus 5.6 and Claude Fable 5.2.